Stopping a running Smart Summary (an AI-generated meeting summary) in a Zoom Meeting SDK for Windows app requires a valid `IMeetingStopSmartSummaryHandler*`, whose `StopSmartSummary()` method ends it. Not every user gets one: the pointer is `nullptr` when the current user can't stop the summary, and the Zoom plugin's example in Anthropic's knowledge-work-plugins repository tests it before use.

```cpp
if (handler) {
    handler->StopSmartSummary();
}
```

The pointer is delivered by the callback announcing that the summary has become active, `onSmartSummaryStateStarted`.